# Required, runtime and runtime-only: comparing Zoom Video SDK iOS values

The partner-built Zoom plugin in Anthropic's `knowledge-work-plugins` repository has a `video-sdk` skill with an iOS environment variables reference. That reference sorts the values of a Zoom Video SDK iOS integration into three groups.

| Group | Names |
| --- | --- |
| Required | `ZOOM_VIDEO_SDK_KEY`, `ZOOM_VIDEO_SDK_SECRET` (server only), `VIDEO_SDK_TOKEN_ENDPOINT` |
| Runtime | `VIDEO_SDK_SESSION_NAME`, `VIDEO_SDK_USER_NAME` |
| Runtime-only | `VIDEO_SDK_TOKEN` |

The required group holds three variables, one of which, the secret, is needed on the server only. The runtime group holds two variables, and the token is listed separately from those five under its own heading, "Runtime-only values".

The two runtime variables have similar names but identify different things. `VIDEO_SDK_SESSION_NAME` holds the session/topic identifier, and the reference says it is generated by the application workflow. `VIDEO_SDK_USER_NAME` holds the session display name, which is derived from the app identity or profile. The first identifies which session is meant, while the second supplies the name displayed in that session.

`VIDEO_SDK_TOKEN` differs from both in where it originates. The reference states that it is generated on the backend and then sent to the iOS app, which uses it to join a session. The three values that exist at runtime thus have three separate origins: the application workflow produces the session name, the app identity or profile yields the display name, and the backend generates the token.